# Three review points in the Claude Code VS Code extension

The Claude Code extension for VS Code gives you three moments to check Claude's work. The earliest comes before anything changes, when you approve a plan. The second comes as Claude proposes each edit and you review it. The last comes afterward, when you read the finished changes. Undoing is a separate action: you rewind your files to an earlier message in the conversation.

The permission mode, which decides when Claude stops to ask for your approval, shapes how much checking happens early. The current mode's name appears at the bottom of the prompt box, the field where you type to Claude in the chat panel. Click that name to pick another mode:

- **Plan** suits the first review point. Claude lays out what it intends to do and makes no changes until you approve.
- **Manual** suits the second. Claude requests permission ahead of file edits and most shell commands.
- **Accept edits** lets Claude change most files in your workspace without a prompt.
- **Auto** hands the review of most actions to a second model, which checks them instead of asking you.

In the two modes that ask less, reading the changes afterward carries more weight. Open the Command Palette (`Cmd+Shift+P` on Mac, `Ctrl+Shift+P` on Windows and Linux) and run **Claude Code: Review Session Changes**. A diff tab opens with the files that Claude edited during this session. You can read it but not edit in it, and it may be incomplete: some files can be left out, such as those that only shell commands changed.